**Letting Claude use your tools while you control access**

Claude is more powerful when it works directly with the systems your team already uses, such as a wiki, code repositories or a warehouse. You decide what permissions and access it gets in those systems. In Claude Cowork, the way to make a tool available is to add a connector for it, repeating that step for every tool Claude should use.